# What Claude Code remembers about your model choices

Some model decisions in Claude Code carry over to later sessions and others disappear when the session ends. The table sorts them.

| Action | How long it lasts |
| - | - |
| Typing `/model <name>` or pressing `Enter` in the picker | Saved as the default for new sessions, in the `model` field of user settings |
| Pressing `s` on a picker row | This session only |
| Continuing on Fable with usage credits at the terminal or in VS Code, signed in with `/login` | Saved for later sessions |
| Answering the mid-session Fable prompt on a Remote Control device | This session only |

The `s` key is bound to `modelPicker:thisSessionOnly` and can be rebound.

The two Fable rows refer to a consent prompt that interactive sessions can show when Fable usage bills to usage credits. It asks whether to continue on Fable with credits or move to your default model. Answering from a remote device requires Claude Code v2.1.323 or later and an interactive terminal session with Remote Control connected. You can also dismiss the prompt: after selecting a Fable model with `/model` you keep your current model, and mid-session Claude Code either ends the turn or continues it on your default model.

Enterprise plans add one more place where a choice is kept. With Claude Code v2.1.280 or later, saving a default with `/model` while logged in with a claude.ai account also records it on that account. Selecting Default or `opusplan` is the exception and does not change the recorded model.